`./agents/setup.sh` provisions the Claude Managed Agents resources for the Sentry autofix quickstart in anthropics/claude-quickstarts. It comes third in this sequence:

```bash
ant auth login
npm install
./agents/setup.sh
```

The script runs `ant apply --yes agents/issue-fixer`, which creates or updates the agent, environment and vault and writes their IDs to `claude-lock.json`, where the app reads them. If the vault has no credential for `https://mcp.sentry.dev/mcp`, the script goes on to run the Sentry login. That first run waits for the user's consent in a browser.